**New here. Is every Safety Notice tied to exactly one Safety Case, like an alert per case?**

No. A Safety Notice is a message from Anthropic that can concern one Safety Case, several of them, or your organization as a whole. You can read notices through the Safety Cases API, which is in beta and part of the Compliance API. Some notices ask for an answer by a set time, given in `respond_by`. When there's no deadline, `respond_by` is `null`.

The mapping doesn't hold in the other direction either, so notices can't serve as your reminder system. An open Safety Case with no file in your Case bucket gets no automatic reminder. To keep track of what's still open, poll the Safety Cases themselves.